**Reviewer rejected my `while True` with `except Exception` around a Claude stream. Overkill?**

*It exists to retry when a tool with `eager_input_streaming` delivers unparseable arguments.*

The reviewer is right on two counts. First, the catch is too wide. An `AuthenticationError` or `RateLimitError` from the Claude SDK would be mistaken for bad tool JSON and retried as such, hiding the real failure. Catch only the JSON parse error, which in Python is the `ValueError` raised from the stream iterator, and let the SDK's typed API errors propagate. In TypeScript, rethrow them from the `catch` block. Second, the loop has no limit. Eager input streaming passes tool input through without server validation, and a re-issued request can fail again, so cap the retries and raise once the cap is reached.